Max, Ultra, and Team API credits, the monthly Claude Platform credits that those Claude plans include, pay for four products and leave out two Claude products:

| Product | Paid for by the credits |
| --- | --- |
| Claude API | Yes |
| Claude Managed Agents | Yes |
| Claude Agent SDK | Yes |
| Playground in the Claude Console | Yes |
| Claude Code | No |
| Extra usage in the Claude apps | No |